**Questions and answers on using the Cafeteria connector for Claude**

**What is needed before the connector can be used?**
A Cafeteria account is required. Cafeteria runs research on young consumers, and the connector lets account holders query the responses from Claude.

**How does sign-in work?**
The Cafeteria connector signs users in with OAuth, an authorization standard.

**Can a query reach all of Cafeteria's tables?**
Each query is scoped server-side to the tables that the user's organization is licensed for. The scoping applies to every query.

**What determines the results that come back?**
Cafeteria's listing in the Claude marketplace names two factors. Results depend on the data available to the user's organization and on the filters that the user chooses.

**Which tools does the connector include?**
There are five. In alphabetical order they are `custom_table_offer`, `mention_count`, `query_cafeteria_tables`, `request_custom_table` and `top_entities`.

**What happens when the data doesn't cover a question?**
The connector can show the user an offer for a custom research table.

**Is the custom table request sent automatically?**
No. Showing the offer and sending the request are separate steps, and the connector passes the request to the Cafeteria team only if the user asks for it.